# Review of a draft runbook: deploying Claude for Microsoft 365 through Integrated apps

A Microsoft 365 administrator submitted this runbook for Claude for Microsoft 365, the Excel, Word, and PowerPoint add-in that is in early access in Claude for Government. This administrator's Microsoft 365 admin center shows **Integrated apps** instead of the **Add-ins** page. The manifest mentioned below is the XML file that tells Office where to load the add-in from.

```text
1. Open Settings > Integrated apps and select Upload custom apps.
2. Enter https://<claude-for-government-host>/office/manifest-fedstart.xml
3. Finish the deployment and tell users it is ready now.
4. Close the ticket when the Claude button appears.
```

**Step 1: incomplete.** The path is right for an admin center that shows **Integrated apps**, but the app type is missing. Add that the administrator chooses **Office Add-in**. Also note that GCC, GCC High, and DoD tenants deploy from **Settings > Add-ins**, so this runbook isn't theirs.

**Step 2: change.** Open the address in a browser, save the file, and upload the saved copy. Uploading spares Microsoft's service from having to reach the Claude for Government host. The same advice applies on the Add-ins page.

**Step 3: reword.** "Ready now" promises too much. Delivery to every assigned user can take up to 24 hours, and a restart of the Office application may be needed before the add-in shows up.

**Step 4: extend.** The confirmation goes further than seeing the button. Sign in as a user who was assigned the add-in, put a question about the open file to Claude, and verify that an answer comes back.